**Are dreams generally available? How do I get in?**

*A teammate told me that Claude Managed Agents can now curate agent memory from old sessions, and I figured anyone could just call it.*

Dreams, the jobs that turn a memory store plus past session transcripts into a reorganized store, are not generally available. Their status is research preview on the Claude API, and you ask for access through the form at https://claude.com/form/claude-managed-agents.

Two beta headers apply to the feature: `managed-agents-2026-04-01` and `dreaming-2026-04-21`. Note that the dates differ, with April 1 on the Managed Agents header and April 21 on the dreaming header.